**`effort` as the first step of a Claude Fable 5.2 migration**

`effort` is the setting that governs how much Claude Fable 5.2 thinks, how many tool calls it makes, how long a turn takes, and how many tokens it uses. A migration to Claude Fable 5.2 begins with it. Set `effort` to `high` explicitly, even though `high` is already this model's default on the Claude API. Then run your evals, the tests that measure results on your own tasks, at `medium` and `xhigh` as well.